**Q: Before adding plugins I like to check what they ship with. As I understand it, Abo Fles Pane lists just one component, a hook. Is that right?**

That's right. Under "What's included", the Claude marketplace listing for Abo Fles Pane names a single component, `register.tsx`, and labels its type as a hook. No other component is named in that list. Abo Fles Pane is the plugin that adds a pane beside the chat for Abo Fles. Although `register.tsx` is the only included component named, the plugin has a dependency outside itself: its listing calls it a companion of the Abo Fles plugin and says that it needs that plugin.